The reg-gap-analysis skill of the privacy-legal plugin, in Anthropic's claude-for-legal repository, ends with a next-steps decision tree that follows the `## Outputs` section of the plugin's CLAUDE.md configuration file. Five default branches exist: draft the X, escalate, get more facts, watch and wait, and something else. They are a starting point, and Claude is told to customize the options to what the skill just produced. The lawyer picks the branch.